**Worked Example: Preparing a Payment with the Mercury Plugin**

Suppose a user has connected a Mercury account to Claude through the Mercury plugin from the Claude marketplace and wants to pay someone. The steps below match each part of the job to tool names from the plugin's list.

1. **Look at recipients.** The plugin has two recipient tools, `getRecipients` and `getRecipient`, one plural and one singular.

2. **Check related records if they matter.** Invoices are covered by `listInvoices` and `getInvoice`. Cards and credit are covered by `listCards`, `getCard`, `getAccountCards` and `listCredit`.

3. **Review what Claude returns.** The Mercury listing warns that AI-generated responses and suggested actions may vary and are not guaranteed, and it asks users to review outputs before taking action. In this example, the user reads the suggested payment before going further.

4. **Set up the request.** The money-movement tools are `requestSendMoney` and `requestTransferMoney`. They set up payments and transfers for approval in Mercury.

5. **Follow the approval request.** For sending money, the matching approval-request tool is `listSendMoneyApprovalRequests`. Had the user set up a transfer, the matching tools would be `listTransferMoneyApprovalRequests` and `getTransferMoneyApprovalRequest`.

Two checks appear in this sequence. One is the user's review of AI-generated output, which the listing asks for before any action. The other is the approval in Mercury, which is where the payments and transfers set up through the plugin are directed.